# How to read a project's tags with the Claude Admin API

The Get Project Tags endpoint retrieves the tags set on a single project. It belongs to the Admin API for project tags, which is in beta for eligible Claude Enterprise organizations. Not every project can have tags.

**1. Get the right key.** The accepted credential is an organization-level Admin API key with the `read:project_tags` scope. Store it in an environment variable, called `ANTHROPIC_API_KEY` in the command below.

**2. Find the project's ID.** The URL has one path parameter, `claude_project_id`, a string that identifies the project. The project tags endpoints don't list projects, so you need to get the ID another way before you call. Pass it along unchanged, because it's meant to be treated as an opaque string.

**3. Add the beta header.** Each request needs `anthropic-beta: ce-project-tags-2026-10-09`. The SDKs and the `ant` CLI attach it for you. With curl, you write it yourself.

**4. Send a GET request** to `/v1/organizations/apps/projects/{claude_project_id}/tags`:

```bash
curl https://api.anthropic.com/v1/organizations/apps/projects/$CLAUDE_PROJECT_ID/tags \
    -H 'anthropic-version: 2026-10-21' \
    -H 'anthropic-beta: ce-project-tags-2026-10-09' \
    -H "Authorization: Bearer $ANTHROPIC_API_KEY"
```

The key travels as a bearer token in the `Authorization` header, and `$CLAUDE_PROJECT_ID` holds the ID from step 2. The `anthropic-version` header, set here to `2026-10-21`, is optional for this endpoint, whereas the `anthropic-beta` header is required.